**Worked example: reading the trace of a subagent run**

This exercise uses the dynamic spawn demo from the Claude Cookbook's "Async multi-agent orchestration" (June 8, 2026), a Python notebook on the Anthropic SDK with `claude-opus-4-8`. A lead agent creates three helpers that sleep 1, 2 and 3 seconds and then report back. One cell runs it:

```python
answer = await run_spawn_lead()
print(f"\n[lead final answer]\n{answer}\n\nTool-call summary:")
print_trace()
```

`run_spawn_lead()` hands back the lead's final answer, and `print_trace()` prints how many times each agent called each tool. The published run with Claude Opus 4.8 produced this summary:

```
helper1: 1×sleep, 1×send_message, 1×wait_for_message
helper2: 1×sleep, 1×send_message, 1×wait_for_message
helper3: 1×sleep, 1×send_message, 1×wait_for_message
lead: 3×wait_for_message, 1×create_subagents, 1×get_status, 1×kill_subagents
```

*What did each helper do?* It slept once, sent one message and waited once. The first report looked like this:

```
send_message({'recipient_ids': ['lead'], 'content': 'done, slept 1s'})
→ delivered to ['lead']
```

*How did three helpers come from one call?* A single `create_subagents` call started all of them and returned `spawned: helper1, helper2, helper3`.

*Why did the lead wait three times?* The reports arrived apart from one another. Each `wait_for_message({})` returned `woke: new messages` and brought one report: helper1's first, then helper2's, then helper3's.

*In what order did the lead act?* The summary shows counts, with the waits listed first. The actual sequence was spawn, status check, three waits, and one `kill_subagents` call at the end.